# How to Shrink an Android App That Uses the Zoom SDK

These steps follow the SDK Size Optimization guide in the Zoom plugin for Claude, part of Anthropic's knowledge-work-plugins repository.

**Step 1: Decide which devices to support.** According to the guide, most modern Android devices (2017 and later) use the `arm64-v8a` CPU architecture. The `armeabi-v7a` architecture should be added only if the app needs to run on older 32-bit devices.

**Step 2: Apply ABI filtering.** ABI filtering limits the build to the CPU architectures the app needs, and it is Zoom's primary recommendation for reducing the size of the APK, the Android app package. Edit `build.gradle` in the app module:

```gradle
android {
    defaultConfig {
        ndk {
            // Modern devices only
            abiFilters 'arm64-v8a'

            // Broader device support
            // abiFilters 'arm64-v8a', 'armeabi-v7a'
        }
    }
}
```

**Step 3: Publish as an Android App Bundle (AAB).** For Play Store distribution, turn on the ABI split:

```gradle
android {
    bundle {
        abi {
            enableSplit = true
        }
    }
}
```

Google Play then generates device-specific APKs automatically, and each user downloads only the architecture that matches their device.

**Step 4: Treat ProGuard/R8 with caution.** The guide lists ProGuard/R8 among the approaches that do not work and warns that it is not fully supported with the Zoom SDK. Users report crashes at runtime even when they apply the rules that Zoom provides, so a developer who turns it on does so at their own risk.